**Q: I only get 100 chats back from the compliance chats endpoint. Is that a hard cap?**

No, 100 is just the default. The `limit` query parameter of the Claude API's `GET /v1/compliance/apps/chats` sets the maximum number of results, and it accepts values from 1 to 1000:

```http
GET /v1/compliance/apps/chats?limit=1000
```

To go beyond one page, pass the response's `last_id` as the `after_id` cursor on the next request. Since `limit` is a maximum, a page can hold fewer chats than you asked for, even none, while `has_more` is true. A short page therefore does not mean the list has ended.